**Q: First day with Claude's Rust SDK. Could someone walk me through a whole Messages call, start to finish?**

There are three steps. `Client::from_env()?` creates the client. `MessageCreateParams::builder()` collects the model, `max_tokens` and messages, with `MessageParam::user(prompt)` for a user turn, and ends in `.build()`. Finally, `client.messages().create(params).await?` sends the request. The types `JsonOutputFormat`, `MessageCreateParams`, `MessageParam`, `Model` and `OutputConfig` all live in `anthropic::types::messages`. This example calls Claude Opus 5.6 with structured outputs, so the reply follows a JSON schema.

```rust
use anthropic::{
    Client,
    types::messages::{JsonOutputFormat, MessageCreateParams, MessageParam, Model, OutputConfig},
};
use serde_json::{Value, json};

#[tokio::main]
async fn main() -> anthropic::Result<()> {
    let client = Client::from_env()?;

    let format = JsonOutputFormat::new(json!({
        "type": "object",
        "properties": { "language": { "type": "string" } },
        "required": ["language"],
        "additionalProperties": false,
    }));

    let prompt = "What language is this? Guten Morgen.";
    let params = MessageCreateParams::builder()
        .model(Model::ClaudeOpus5_6)
        .max_tokens(1024)
        .messages([MessageParam::user(prompt)])
        .output_config(OutputConfig::new().format(format))
        .build();
    let response = client.messages().create(params).await?;

    let answer: Value = response.parse_output()?;
    println!("{answer:#}");
    Ok(())
}
```